To keep traffic uniform, the outbound proxy at a radio station drops the header that names client software. The developer of the station's playlist-logging agent wonders whether Anthropic can still tell what kind of software is calling.

With self-hosted Claude Managed Agents, two markers let Anthropic count usage. One is the `User-Agent` header, which names the server software and its version and appears on every model call and every request to list models. Anthropic can use it where it arrives, such as on calls to the Claude API and to Microsoft Foundry.

The other marker lives in the request body: the label `cma-server`, sent as `metadata.user_id`. Because it isn't a header, the station's proxy rule leaves it in place. Where a call carrying that label reaches Anthropic, Anthropic can count it as self-hosted Managed Agents usage even though `User-Agent` was removed.